An icon picker in an interior-design studio's activity stream chooses a PDF, image or spreadsheet symbol from each uploaded file's extension. Every Claude upload gets the generic icon, including old ones the developer re-fetched as a test.

The Compliance API Activity Feed does not carry those names. Activities about a file, project document or artifact omit its name or title: as of September 24, 2026, their `filename` and `title` fields are always `null`, an empty string, or left out. The same holds for activities recorded before that date, which is why re-fetching old entries changed nothing.

The parser should accept all three empty forms and rely on the ID, such as `claude_file_id` on file events. A name comes from passing that ID to the matching Compliance API metadata endpoint with a Compliance Access Key holding `read:compliance_user_data`, and only while the file has not been deleted.